`permissions.denyInsteadOfPrompting` (Claude Code v2.1.319 or later) comes with a stopping point in auto mode, the permission mode where a background classifier checks actions such as shell commands before they run. With the setting on, a turn ends once 20 consecutive calls have been blocked by the classifier or refused by a safety check. You then see:

```text
20 actions were refused and no work went ahead in between, so Claude stopped.
```

In a `-p` run, that turn is reported as `error_during_execution`.